A math-tutoring app's test script quietly runs a failed problem again and keeps whichever answer comes last. The pass rate looks excellent, and the developer cannot say whether a given row's cost belongs to the first try or the second.

Any Claude app eval runner that can re-run failed cases needs explicit case-retry semantics. That is a stated decision about which attempt's grade, transcript and usage land in the results.

The recommended default is strict scoring per attempt. A problem that passed only on retry counts as a fail, unless the developer deliberately decides otherwise. Cost follows a separate rule: every attempt is counted. For the tutoring app, a problem answered wrongly first and correctly second is scored as a fail by default, and both calls appear in the cost.